Marisol builds mobile apps for a regional bank and often kicks off Claude Code work from her phone on the train, then from her desktop at the office. She hears that her company plans to move that work onto its own servers and wonders whether she will have to learn a new way to begin a session.

She won't. The change her company is considering is self-hosted environments, announced by Anthropic in public beta on Aug 6, 2026, which run Claude Code sessions on infrastructure the organization owns. Sessions in these environments are still started from the web, mobile, desktop, or a routine. The difference is where they run: inside the company's network instead of on Anthropic's infrastructure. Marisol can keep starting sessions from mobile and desktop, while the sessions themselves run close to her company's internal services and toolchains.